**One extra line in Ruby's raw-schema request to Claude**

Set three raw-schema requests for Claude's structured outputs side by side, and the Ruby one contains a field the others skip. Structured outputs make the reply conform to a JSON schema. PHP code hands just the schema to `JSONOutputFormat::with(schema: ...)`, and Rust code hands just the schema to `JsonOutputFormat::new(...)`. The Ruby SDK request describes the format as a plain hash, with the format's kind written in it explicitly.

```ruby
output_config: {
  format: {
    type: "json_schema",
    schema: {
      type: "object",
      properties: { urgent: { type: "boolean" } },
      required: ["urgent"],
      additionalProperties: false
    }
  }
}
```

That hand-written field of `output_config.format` is `type: "json_schema"`.